Workflows, best practices and general guidance need a home in an Agent Skill, the packaged directory that specializes Claude for a domain on Claude Platform. That home is a layer costing under 5k tokens, a cost incurred only once a request triggers the Skill. A developer writes this how-to material as the main body of `SKILL.md`, and among the three loading levels of a Skill it is called Level 2: instructions.